Tool runner support, currently in beta, covers seven of the Claude API SDKs: Python, TypeScript, Java, Go, Ruby, PHP and C#. In those languages the runner calls the API, executes the tools Claude requests and returns the results until Claude is finished with tools. Rust is not on the list. A Rust agent uses the manual agentic loop, in which your own code performs those same steps.